**Briefing: credibility and audience in the growth-pulse skill**

**Subject.** The growth-pulse skill is part of the small-business plugin in Anthropic's GitHub repository anthropics/knowledge-work-plugins. Its gotchas reference file lists ways that growth advice can be confidently wrong. The stated stake is money, since owners reallocate real budget according to the skill's report, called the pulse, and a believable error costs them.

**Readers.** The file describes the audience as owner-operators, often serving as their own whole marketing department. Claude is told to drop marketing vocabulary they don't use, because funnel-speak makes the pulse seem meant for someone else. "Top-of-funnel velocity improved while MQL-to-SQL conversion degraded" becomes "More new leads came in than last month, but fewer of them turned into real opportunities." The file comments: "Same finding. One of them gets acted on."

**Recommendations.** "The credibility of the recommendation is the asset," the file says. Three urgent actions in every pulse teach the owner to treat them as filler and skip them. Suggestions such as "Review your pricing" or "Think about a referral program" are faulted as generic and unprompted by any number. On a quiet month the better answer says nothing is urgent and names one data-backed item to watch.

**Conflicting data.** An ad platform's conversion count and the lead count in the CRM (customer relationship management system) normally differ, owing to different attribution windows and definitions. Claude reports both, names the gap and says which it used and why. With 60 platform conversions against 41 CRM leads, the example chooses the CRM figure, the leads the team actually worked.

**Overlooked finding.** The sales-funnel stage with the heaviest loss is usually the most valuable finding and almost always cheaper to fix than a new campaign, yet it gets buried because it isn't a headline number.